A product lead at a recruiting software startup has built a feature on Claude, and progress has stalled. Her engineers are split between changing the model and rebuilding the software around it. The description of Tsukumo Labs' Code with Claude session points to a third place to look. It argues that for most Claude-powered products "the bottleneck isn't the model or the harness, it's the missing observation layer upstream of every prompt." The harness is the software that surrounds and runs the model. Upstream means earlier in the process, before any prompt is written. The argument is tied to Tsukumo Labs' own experience: the company turns opt-in desktop traces into reviewed specs that run as Claude-powered agents, and it found that segmenting noisy, cross-app activity into stable patterns was the hard part. The claim covers most such products, so it may or may not fit hers.